**Prerequisites for Claude Enterprise domain claiming**

Domain claiming, which migrates personal Claude accounts on a company domain into a Claude Enterprise workspace, can be enabled only after the organization has met all four of these requirements:

1. Organization creation is restricted on the verified domain.
2. Domain verification through DNS is complete.
3. Single sign-on (SSO) is actively enforced; having it configured is not enough.
4. Either JIT provisioning or SCIM is enabled.

The requirements are there so that people are not locked out of Claude while the migration takes place.